**The transcript says `claude_project_id` is null and tags are empty. So no project, no tags?**

*I fetched one cloud session's messages through the Compliance API to check its tags.*

You picked the right call for tags: a remote session's current tags are in `session.tags` in the response from `GET /v1/compliance/apps/sessions/remote/{session_id}/messages`. The project conclusion doesn't follow, though. In that response `claude_project_id` is always `null`, whether or not the session is in a project.

```json
"claude_project_id": null,
"scheduled_task_id": null,
"tags": {}
```

Since a session in a project can show `{}`, check the list endpoint, `GET /v1/compliance/apps/sessions/remote`, to see whether this one is in a project. Both endpoints are limited to Claude Enterprise organizations.